**I ran the tool. How do I hand the output back to Claude?**

*My code executed the function Claude asked for. Should the output go in an assistant message, since it answers Claude's own request?*

It goes in a user message. In the Claude API, you return tool output as a `tool_result` block inside a message with `role: "user"`. Set `tool_use_id` to the id of the `tool_use` block in which Claude requested the call, and put the output in `content`. In TypeScript, with `response` as Claude's reply and `getWeather` as your lookup:

```typescript
const getWeather = (city) => `${city} today: 34F, snow flurries`;

function runTool(name, input) {
  switch (name) {
    case "get_weather":
      return getWeather(input.city);
  }
}

messages.push({ role: "assistant", content: response.content });

const toolResults = response.content
  .filter((block) => block.type === "tool_use")
  .map((block) => ({
    type: "tool_result",
    tool_use_id: block.id,
    content: runTool(block.name, block.input),
  }));

messages.push({ role: "user", content: toolResults });
```